When was a connected Slack workspace set up for Claude Tag? The Anthropic Terraform provider reports one timestamp for this, regardless of the route by which setup took place, and it stays the same while the workspace keeps the same `id`. Two reads that return an identical `id` therefore return an identical setup time. That timestamp is the read-only `created_at` attribute of `anthropic_beta_claude_tag_slack_workspace`.

```hcl
output "setup_time" {
  value = data.anthropic_beta_claude_tag_slack_workspace.main.created_at
}
```